The developer of a real-estate listing assistant compares consecutive request logs and sees no differences, so he concludes that Claude Haiku 5.5 keeps all its earlier reasoning. His conversations include property photos passed by URL, and his logger captures only part of each request.

Claude Haiku 5.5 has preserved thinking: a replayed `thinking` block stays valid only when the `system` prompt, `tools` and earlier messages match what produced it. A comparison done on the client cannot settle that question. It can miss what it cannot see, such as the media bytes behind a URL or an edit in a part of the request the capture left out. It can also flag changes that the API tolerates. The Claude API's response is the only ground truth, so he should replay a test slice under the `thinking-binding-controls-2026-08-01` beta header with `prefix_mismatch_behavior` set to `"drop_block"` and read what comes back.